**Q: I'm new to estimating, so bear with me. When a customer pushes back, what's actually the harm in just starting a clean quote? It seems tidier to me.**

A: The `quote-build` skill in Anthropic's Claude for Manufacturing plugin names three harms. Treating a customer's counter (their pushback on an existing quote) as a fresh quote is, in the skill's account, how a plant ends up with four versions in circulation, with no record of what was conceded, and with two people quoting the same job to the same customer at different prices. According to the skill this happens constantly, and it calls the problem "entirely a bookkeeping failure." Its remedy is to have Claude revise the existing quote in place and keep a change record of each revision.